**Claude Opus 5.6 rejections and the two ways forward**

Claude Opus 5.6 requests are rejected by Amazon Bedrock when the account has data retention turned off and is not confirmed for zero data retention. One way forward is 30-day retention: open the model's card from AWS's Anthropic model cards and follow the instructions there. The other is for customers who need zero data retention. They should stay on Claude Opus 5.5 until their AWS or Anthropic account team confirms the account.